**Asking for a form answer and a sampled message together**

A Model Context Protocol (MCP) server that needs both a GitHub username from the user and a sampled message from the client does not have to ask for them one at a time. Under the 2026-07-28 specification it can give each need its own key: `github_login` with method `elicitation/create`, and `capital_of_france` with method `sampling/createMessage`. Both entries sit side by side in the same map, despite being different kinds of request. In the Multi Round-Trip Requests (MRTR) pattern, that shared map is a single `InputRequests` object.